A marketing analytics tool has a hand-written router that scans each request for words like "spreadsheet" or "slides" and picks a prompt. It fails when a user asks for both.

Agent Skills on the Claude API can replace that router. Skills are folders of instructions, scripts and resources, listed in a Messages request's `container`. A supported model such as `claude-opus-5-6` automatically loads and uses the listed Skills when they are relevant to the request, and multiple Skills compose together for complex workflows. This Python request offers Anthropic's Excel and PowerPoint Skills at once, with the required code execution tool:

```python
client = anthropic.Anthropic()

response = client.messages.create(
    model="claude-opus-5-6",
    max_tokens=4096,
    container={
        "skills": [
            {"type": "anthropic", "skill_id": "xlsx", "version": "latest"},
            {"type": "anthropic", "skill_id": "pptx", "version": "latest"},
        ]
    },
    messages=[
        {"role": "user", "content": "Analyze sales data and create a presentation"}
    ],
    tools=[{"type": "code_execution_20250825", "name": "code_execution"}],
)
```